Revenue, EBITDA, margin and the EV/EBITDA multiple appear in a table with two fiscal-year columns, one of which is an estimate. Next to that Key Financials table, a quadrant for stock performance and ownership pairs a one-year stock chart with top shareholders and their percentages, illustrated by placeholder entries such as "Vanguard: X.X%". Both quadrants are drawn in the layout template for `/one-pager`, the one-page company profile command of the Investment Banking plugin in Anthropic's anthropics/financial-services repository.